**Q: I use yarn classic. After bumping the Claude Agent SDK, my program runs fine, but some TypeScript types no longer resolve. Why?**

Version 0.3.143 of the Claude Agent SDK for TypeScript moved two packages, `@anthropic-ai/sdk` and `@modelcontextprotocol/sdk`, from `dependencies` to `peerDependencies`. Both are bundled, so runtime is unaffected, and that explains why your program still runs.

The difference shows up in types and depends on the package manager. npm, bun and pnpm install the two peer dependencies automatically. Yarn classic users should add `@anthropic-ai/sdk` and `@modelcontextprotocol/sdk` to the project explicitly to get full TypeScript type resolution.